For each client briefing, a policy consultant named Ines splits a broad question into five smaller ones, searches the web for each in turn, and stitches her notes together. Her developer colleague asks whether several agents could do the searches at the same time.

The Research Agent demo in Anthropic's Claude Agent SDK demos repository shows that design. It is a multi-agent research system that coordinates specialized subagents, meaning helper agents that each take on part of the job. It breaks a research request into subtopics, spawns parallel researcher agents to search the web, and synthesizes the findings into a detailed report. It also demonstrates detailed subagent activity tracking.

The colleague clones anthropics/claude-agent-sdk-demos, enters the Research Agent's directory and follows its README. The demo is for local development only, so it should not be deployed to production or used at scale.